A crop-advisory app for farm cooperatives switched the payer of its soil-report feature three times in one week of testing. The developer now wants to know which reports went to a cooperative's bill, and the saved responses all look alike.

With Linked billing, a beta Claude Platform feature that bills Claude API requests to a customer's Claude organization, no response says who paid. A billed request that succeeds returns a normal response. The app therefore has to record each `bill_to: "user_profile"` request in its own logs when it sends it. In the Python SDK:

```python
import logging
import anthropic

client = anthropic.Anthropic()
profile_id = "uprof_01HV9Z"

logging.info("sending bill_to=user_profile profile=%s", profile_id)
message = client.beta.messages.create(
    model="claude-opus-5-6",
    max_tokens=1024,
    messages=[{"role": "user", "content": "Summarize this soil report."}],
    betas=["user-profiles-billing-2026-10-01"],
    user_profile_id=profile_id,
    billing_policy={"type": "billing_policy", "bill_to": "user_profile"},
)
```

Here `profile_id` names the customer's user profile. Any request that sends `billing_policy` needs the beta header shown in `betas`.